The tier-to-plan direction of check O6 (artifact alignment) in Anthropic's `k12-lesson-differentiation` skill, from the k12-teacher-skills repository, starts from what each tier document prints for students. The list covers every problem, the extension and its printed sub-parts, anything printed on one tier only, the exit ticket, "If you finish early" and "Reflect." Each item must appear in that tier's **Worksheet tasks** line in the teacher plan with its scaffold, or built-in support, named. The skill's example is "P1 (tape diagram + sentence support)" rather than just "P1".